"If we tell it to hold back, won't it skip half the ticket?" asks the lead developer of a ski resort app. The ticket lists lift wait times, closure notices and a sort order, and the team wants Claude Fable 5.1 to stop adding unrequested fixes and spare test files without dropping any of the three.

Anthropic's scope instruction for Claude Fable 5.1 covers this worry. After telling the model to report unrelated bugs as follow-ups, build one reading of an ambiguous task and limit committed tests, it ends with this sentence:

```text
This is about extras only: implement every behavior the task asks for, completely.
```

The limits therefore apply to additions beyond the request, and all three ticket items must be built in full. With the instruction, Claude Fable 5.1's extras drop substantially while task success shows no measurable change.